**Finding the notices about one compliance review case**

When you are working on a single case, identified by an `rvc_...` ID, you can fetch just the notices from Anthropic that list it among their `case_ids`. Take care with an empty result: a case that the API key can't read also produces an empty list, so an empty response does not prove that the case has no notices. The filter is the optional `case_id` query parameter on List Review Notices, `GET /v1/compliance/review/notices`, in the Claude API's beta Compliance API.